A product manager, Ingrid, oversees a set of tools that let a language model query her company's project tracker. Her developers rewrote several tool descriptions, and she wants a few headline numbers to compare the runs before and after.

Her team tests its MCP server with `evaluation.py`, the script in the mcp-builder skill of Anthropic's anthropics/skills repository. The script has an agent answer the questions in an evaluation XML file and then generates a report. The report's summary statistics are four figures:

- accuracy, given as correct/total
- average task duration
- average tool calls per task
- total tool calls

Ingrid can set these four numbers from each run side by side. Accuracy shows how many questions were answered correctly, while the other three show how much time and how many tool calls the work took. The same report also contains per-task results.